**Q: After Claude asks for a tool and I run it, can I just add the result to my history? I figured Claude already knows what it asked for.**

Add Claude's own turn too. Every iteration of an agentic loop on the Claude API appends two messages in order. The first is the assistant message containing `response.content`, which holds the tool request. The second is a user message whose content is the list of `tool_result` blocks. The next request sends the updated `messages` and includes `tools` again. With the Anthropic Python SDK:

```python
messages.append({"role": "assistant", "content": response.content})
messages.append({"role": "user", "content": tool_results})

response = client.messages.create(
    model="claude-opus-5-6",
    max_tokens=1024,
    tools=tools,
    messages=messages,
)
```

`tool_results` is your list of result blocks for this turn, and `tools` is your array of tool definitions.